Census transcriptions on a family-history website come back from the lookup function cluttered with scanner notes. The developer, whose assistant runs on claude-opus-5-6 through the Claude API, wants to tidy that text and mark it for caching before Claude reads it.

The tool runner, a beta helper in Claude's SDKs that runs tools and manages the request loop, allows a tool result to be changed before it goes back to Claude. The edit can transform the output, or it can attach metadata such as `cache_control`, which turns on prompt caching for that result.

How far this goes depends on the SDK. Python fetches the results with `runner.generate_tool_call_response()` and TypeScript with `runner.generateToolResponse()`. C# does not currently support modifying results before they are appended. Go offers no hook for the outer `tool_result` block, although a Go handler can set `cache_control` on the inner content blocks it returns.